**From a downloaded archive to a ready server**

You have the `.tar.gz` file and want a server that reports it is ready. Unpack it with `tar -xzf <archive>.tar.gz && cd <archive>/compose`, where `<archive>` stands for the file's name without the `.tar.gz` suffix. In that directory, write the `.env` file with the secrets, then run `docker compose up --build -d`. Finish by calling `curl -s http://127.0.0.1:8400/cma-server/readyz` to check readiness. That sequence starts the development-only Docker Compose stack of self-hosted Claude Managed Agents.